# Questions and answers: running a saved Claude Code workflow

These answers cover dynamic workflows in Claude Code, the JavaScript scripts that orchestrate many subagents, once they have been saved as commands that run as `/<name>`.

**Must I edit the script when the input changes?**
No. Supply input at invocation through the `args` parameter. Inside the script it is a global variable named `args`. Typical values include a question to research, a list of paths to target, or a configuration object.

**What does passing input look like?**

```text
/triage-issues [1024, 1025, 1030]
```

The saved `triage-issues` workflow receives a JSON array of issue numbers and can call array methods on `args`.

**What if I pass nothing?**
The `args` global is `undefined` in the script.

**Can I stop approving it every time?**
In manual or accept edits mode in the CLI, choose **Yes, and don't ask again for `<name>` in `<path>`**. The run starts, and that workflow no longer prompts in that project. Claude Code offers the option for bundled, saved, and plugin workflows run by name, and withholds it for a script written for the current task.

**How do I allow it in `claude -p` or the Agent SDK?**
Those runs show no approval prompt, and the Workflow tool call goes through normal permission evaluation. One route is an allow rule: `Workflow(triage-issues)` approves this saved workflow, and plain `Workflow` approves them all.

**I approved the launch, so why do prompts still appear mid-run?**
The workflow's subagents use your permission rules. List the tools they need in your allow rules before you start a long run.